**Avoiding resending the whole conversation to the Messages API**

*Shipping the full history on every Claude call feels wasteful. Can the API hold it for me so I can delete my own conversation store?*

The API can hold it, but keep your store. Message threads, a beta feature of the Claude Messages API, let the API keep the conversation, so each later request sends only the new messages. This differs from the default stateless behavior, where every request carries the full history. A thread is best-effort and short-lived, though, which means your application still has to keep the whole conversation itself. Use threads to reduce what later requests send, and keep treating your own copy as the lasting record.